# Acceptance criteria: the sandbox image for our self-hosted agent

The story is done when the image below passes every criterion. It hosts a worker for a `self_hosted` environment in Claude Managed Agents (beta on the Claude API and Claude Platform on AWS). The worker is the process that claims sessions and runs their tools on our infrastructure.

**Skills**

1. Given a claimed session, each downloaded skill appears at `<workdir>/skills/<name>/`, where `<workdir>` is the worker's working directory.
2. Given a skill that ships an executable, the agent can run it directly. With the `ant` CLI worker or an SDK worker, no extra step is needed, because extraction preserves the executable permissions recorded in the bundle. Any script of ours that downloads skills by itself must set those permissions.

**Memory stores**

3. Our tooling never guesses a store's location. It reads `mount_path` (Java, PHP: `mountPath`; C#, Go: `MountPath`) from the session's memory store resource. The value is a full path shaped like `/mnt/memory/<store>/`, for example `/mnt/memory/user-preferences/`, with one directory per attached store.
4. Monitoring treats these directories as temporary. The worker creates them on claiming the session. It deletes them on a graceful worker stop, or when it finishes with the session: the session ends, its work item is stopped, or the idle limit is reached. Only local copies disappear, and the store keeps its memories.

**Deliverables**

5. The agent's system prompt names one collection directory by full path, and the worker's file tools can write to it.
6. That directory sits inside the working directory, such as `/workspace/outputs` under `/workspace`. An exception is allowed only for an SDK worker that lists the outside directory in `allowed_roots` (TypeScript: `allowedRoots`; Go: `AllowedRoots`).